**Q: My dashboard has a lot of Chart.js charts on one page. I seem to remember that Anthropic's dashboard skill says to switch the animations off in that case. Is that correct?**

Yes. The build-dashboard skill, found in the data plugin of Anthropic's knowledge-work-plugins repository, lists this among its chart performance guidelines. For dashboards with many charts, it advises disabling animations by putting this setting in the Chart.js options:

```javascript
animation: false
```

The advice is tied to that condition of having many charts, and the skill does not name a chart count at which it starts to apply.